Vibe.co's connection to Claude exposes six tools that list audiences for streaming TV campaigns. They are `list_crm_audiences`, `list_company_list_audiences`, `list_firmographic_audiences`, `list_lookalike_audiences`, `list_url_matching_audiences` and `list_public_audiences`. Vibe.co is a self-serve streaming TV advertising platform, and these tool names are shown in its listing on the Claude marketplace.